While comparing open standards for a report, an analyst named Yusuf asks one question of each project: if everyone else has decided, can anybody still overrule them? He reaches the Model Context Protocol (MCP).

In MCP, that power lies with the Lead Maintainers, a role commonly known as BDFL, or Benevolent Dictator for Life. Lead Maintainers hold final authority and can veto any decision made by Core Maintainers, who steer overall direction, or by Maintainers, who steward specific areas. They appoint and remove Core Maintainers, and they are administrators on all project infrastructure. Yusuf adds two details to his entry. Lead Maintainers are themselves part of the Core Maintainer group, and they are expected to articulate their reasoning publicly.